The customer service example for the Claude API memory tool shows stored files shaping a reply. A user wants help responding to a ticket. Claude (the tool works with Claude 4 and later models) asks to view `/memories`, and the application's listing reveals two files, `customer_service_guidelines.xml` and `refund_policies.xml`. Claude then views the guidelines file. Having read it, Claude offers to craft a response based on those guidelines and asks the user for the ticket details.